KPMG is one of the world's largest professional services firms, according to a Claude article dated November 23, 2026, that interviewed KPMG US Vice Chair Todd Lohr. The article put its workforce at more than 276,000 employees, who provide audit, tax, and advisory services across 138 countries and territories. It also noted that much of the data KPMG handles belongs to the firm's clients, who are often in highly regulated industries.